**Claude Opus 4.5 and Claude Opus 4.6 as web app builders**

Both Claude Opus 4.5 and Claude Opus 4.6 can build complex, real-world web applications, and their frontend design is strong. That strength comes with a caveat: when a prompt gives no design direction, models can fall back on generic patterns. Users have a name for the resulting look, the "AI slop" aesthetic. A developer who calls either model through the Claude API and cares how the interface looks should include design guidance in the system prompt instead of relying on the defaults.